**Q: Our users often wander off mid-chat. If the thread expires, do I have to catch the error and rebuild it myself when using the SDK helper?**

The helper handles that case. A message thread (beta, Claude Messages API) is a short-lived server-side copy of the conversation that expires 5 minutes after its last request. Continuing an expired one returns a 404 with the code `thread_not_found`.

The SDK thread helper, created with `client.beta.messages.thread(...)` in Python or TypeScript, keeps the full conversation in memory and replays it automatically, one time. A replay sends the whole conversation in a new create request. Three error codes trigger it: `thread_not_found`, `thread_already_continued` and `thread_continue_in_flight`. By default, `thread_fingerprint_mismatch` and `thread_unsupported_request` still reach your code.